**Q: Which Word versions does Claude for Word need? My Mac is a few years old.**

The Claude for Word add-in runs on three kinds of Word:

* Word on the web
* Word on Windows with a Microsoft 365 subscription, Version 2205, build 15202.10000 or later
* Word on Mac, version 16.61, build 22040100 or later

On a Mac, check the operating system as well as the Word version, because the add-in also requires macOS 13.3 or later. If your Mac runs an earlier macOS release, use Word on the web in a current browser. The add-in is available on Pro, Max, Team, and Enterprise plans.